**What the Kotlin MCP weather example can look up**

A forecast for a pair of coordinates and the alerts for a US state are the two lookups offered by the example weather server built with the Model Context Protocol (MCP) Kotlin SDK. The National Weather Service (NWS) API supplies the data, which limits forecasts to places in the United States. For a forecast, the caller must pass numeric `latitude` and `longitude` to the tool `get_forecast`. For alerts, the caller must pass a two-letter `state` string (CA or NY, for example) to `get_alerts`. A client needs support for protocol version 2025-11-25 to connect; support for 2026-07-28 alone does not work.